**Q: Quick check on Claude Security with Bedrock: AWS has to trust GitHub through an OIDC provider, and the audience is `sts.amazonaws.com`, right?**

Yes. For the Claude Security plugin's GitHub Action to sign in to Amazon Bedrock with an IAM role, the AWS account needs an IAM OIDC identity provider for GitHub. Create one only if the account doesn't already have it, using these two values:

- Provider URL: `https://token.actions.githubusercontent.com`
- Audience: `sts.amazonaws.com`

The IAM role made for the scan job then trusts that provider, and the workflow adds `id-token: write` to its `permissions`.